A hook that prints a worktree path passing through a symlink inside the project will see that path refused in Claude Code 2.1.325. The refusal comes from EnterWorktree, and the `WorktreeCreate` hook should output the real path instead. Separately, `scalar`'s set-up commands, `git maintenance register|start` and `git bisect run` are refused for sessions and agents isolated in a worktree, which are told what remains available. That second restriction is the release's change to worktree isolation.